Adding members to a Zoom group is a POST to `/groups/{groupId}/members`, GET lists them, and PATCH or DELETE on `/groups/{groupId}/members/{memberId}` updates or removes one. Admins are listed and added with GET and POST at `/groups/{groupId}/admins` and removed with DELETE `/groups/{groupId}/admins/{userId}`. Channels are listed by GET `/groups/{groupId}/channels`. Groups are listed and created at `/groups`, and `/groups/{groupId}` takes GET, PATCH and DELETE. The Zoom plugin in anthropics/knowledge-work-plugins files all of these under the Groups tag of the Zoom Users API.